**Does recovery on a thread need a new create request?**

It depends on what the recovery request does. For an unfinished turn on a message thread with no usable resumption token, merely adding a `user` message doesn't call for one. Any other recovery does, and the new create request has to hold the whole conversation. Claude Platform's Resumable Messages beta adds one more case: fall back to the full conversation in a new create request when the attempt to add the message returns `thread_not_found`.